Agents in Claude Managed Agents (beta) persist after they are created, so each one is made a single time and then referenced by its ID. The recommended workflow defines agents and environments as files under version control and syncs them with the CLI command `ant apply`. Creating them from code, for instance with `client.Beta.Agents.Create` in C#, is for cases where it can't be avoided; that code should run during setup and save the resulting IDs for later use.